Reusing one script for both kinds of wrapping in Claude Code fails because the input arrives in two different shapes. A script ending in `exec "$@"` expects the command as individual arguments. A script that re-evaluates `$1` expects the whole command as one shell-quoted string. The first shape is what `CLAUDE_CODE_PROCESS_WRAPPER` supplies for Claude Code's own processes, from v2.1.208 and not on Windows. The second is what `CLAUDE_CODE_SHELL_PREFIX` supplies for Bash tool calls, hooks and similar shell commands. The incompatibility runs in both directions.